A DevOps consultant uses vim mode in Claude Code and is tired of hitting Escape twice to dismiss a question once her cursor is in the free-text `Other` row. She wants a single press.

Claude Code offers this through a keybinding. She binds another key to the `select:cancel` action in the `Select` context, which covers generic select and list components, in `~/.claude/keybindings.json`:

```json
{
  "bindings": [
    {
      "context": "Select",
      "bindings": {
        "ctrl+q": "select:cancel"
      }
    }
  ]
}
```

After she saves, Ctrl+Q closes a question where one option is selected, directly from the `Other` row, whether the row is in INSERT or NORMAL mode. The key should be one pressed with Ctrl or Alt.

Two cases are excluded. In screen reader mode, or in a question where several options can be selected, the bound key does not cancel, and she uses Escape instead.